Telling a running Claude Managed Agents session that its user is on New York time takes one sentence of system-level text, wrapped as a text item. Anywhere from 1 to 1000 such items may share one event. They sit in the `content` list of a `system.message` event, which Python code places in the `events` list of a beta SDK call:

```python
client.beta.sessions.events.send(
    session.id,
    events=[
        {
            "type": "system.message",
            "content": [
                {"type": "text", "text": "The user's current timezone is America/New_York."},
            ],
        },
    ],
)
```